**No second format to learn for scheduled sessions**

A mounted repository, vault credentials and a spending cap are written the same way whether a Claude Managed Agents session (beta, `managed-agents-2026-04-01`) is started directly or fired on a schedule. The fragment below, with a $5 cap expressed in cents, is valid optional config for CreateSession and equally for CreateDeployment:

```json
"resources": [
  { "type": "github_repository", "url": "https://github.com/owner/repo", "authorization_token": "ghp_..." }
],
"vault_ids": ["vlt_abc123"],
"budget": { "type": "limit", "max_list_cost": { "amount": "500", "currency": "USD" } }
```

A CreateDeployment body may additionally include `name` and `async_tools`, for instance `{"type": "enabled"}`.